**Getting the new file fields without renaming every call**

Hundreds of calls in a museum's Ruby catalog app go through `client.beta.files`. The maintainer wants each stored file's expiry date, but `expires_at` never shows up.

Older SDK releases send the `files-api-2025-04-14` header from the beta Files API namespace even when no beta names are passed, and that header's file objects omit `expires_at`. From the following releases onward, the beta namespace stops sending the header and returns the stable namespace's shapes under `Beta`-prefixed type names:

- Python 1.2.0
- TypeScript 0.122.0
- C# 12.44.0
- Go 1.68.0
- Java 2.59.0
- PHP 0.45.0
- Ruby 1.67.0
- Rust 0.1.0, its first release

Upgrading to Ruby SDK 1.67.0 or later lets the existing calls stay. List responses also change to `{ data, next_page }`, so paging code needs an update. Switching to the stable `client.files` is the other route.